A neuroscience group leader is wary of training that leaves her with nothing but notes. Her actual irritations are concrete: she re-explains her project every time she opens an AI conversation, she falls behind on new publications, and she has no way to judge whether a newly released model is any better for her lab.

In AI Fluency for Scientists, a Claude Academy course in beta, learners build three things that answer those irritations. The first is a workspace where Claude already knows their research, so they stop explaining it. The second is an agent that finds the new papers in their field and reports to them every week. The third is a five-task benchmark, a small personal test set that shows whether a new model is better at their work.